**Q: What can I actually pass as `agent` when I create a Claude Managed Agents session? I've only ever used the ID string.**

The `agent` parameter on session creation (Claude Managed Agents is in beta) takes three forms:

1. An agent ID string, which starts the session on the agent's latest version.
2. A pinned-version object with `type: "agent"`, which fixes the exact version that runs.
3. An overrides object with `type: "agent_with_overrides"`, which changes parts of the configuration for that one session.

In the Python SDK, the three values look like this:

```python
latest = agent.id
pinned = {"type": "agent", "id": agent.id, "version": 1}
overridden = {"type": "agent_with_overrides", "id": agent.id, "system": None}

session = client.beta.sessions.create(
    agent=pinned,
    environment_id=environment.id,
)
```